**Q: I'm new to SQL reporting and my rates sometimes look off. What does Anthropic's `/validate-data` skill check about grouping, rates and dates?**

Three of the calculation checks in the pre-delivery QA checklist of `/validate-data` (a skill in the data plugin of Anthropic's knowledge-work-plugins repository) deal with this. The aggregation logic check confirms that GROUP BY includes all non-aggregated columns and that the aggregation level matches the analysis grain, meaning the level of detail the analysis is about. The denominator check confirms that rate and percentage calculations divide by the right number, and that this denominator is non-zero. The date alignment check confirms that comparisons use time periods of the same length, and that partial periods are either excluded or noted.